**Q: What gets logged when Claude works in a Claude Tag channel?**

Claude Tag records three kinds of activity made with agent credentials: every routine, every memory write and every network call. Agent credentials are the ones admins attach to Claude's own identity, as opposed to a user's personal logins. There is also a second trail outside Claude Tag. Because Claude acts under its own service accounts, those same actions land in each connected system's own logs. Anthropic suggests that admins read the audit trail before extending Claude's access further.